A developer of a product-comparison site connects to a reviewer agent's own feed and asks for word-by-word output. The URL is checked and correct, the reviewer clearly does its job, and still not one fragment of text shows up.

The cause lies in what Claude Managed Agents (beta) previews. In a multiagent session, a subagent's thread stream accepts the `event_deltas[]` opt-in, but deltas are produced only for plain assistant text. A reply from a subagent to its coordinator, the agent that delegated the task, travels as an `agent.thread_message_sent` event, and such replies are never previewed. A worker whose only output is its report back therefore streams zero deltas, even when the opt-in is right and the thread is the right one. The reviewer's prompt is what needs changing: have it write the comparison as a plain assistant message in its thread first, then report.